Two directories in Anthropic's Claude for Financial Services repository (anthropics/financial-services) hold the same kind of content. Under `plugins/vertical-plugins/<vertical>/skills/` sits the version that is written once per vertical. Under `plugins/agent-plugins/<slug>/skills/` sits a synced copy, limited to what a particular agent needs. The content in both places is domain expertise, working conventions and step-by-step methods, which Claude picks up automatically whenever they apply to the work at hand. These files are the repository's skills.